**I always assumed "soft-deprecated" in MCP was a milder status than "deprecated". Is it?**

Not under SEP-2596 (created 2026-04-17), the Model Context Protocol's feature lifecycle and deprecation policy. Before it, the HTTP+SSE transport was called "deprecated" and the `includeContext` values `"thisServer"` and `"allServers"` were called "soft-deprecated". The policy classified both features as Deprecated so that the two terms carry one defined meaning.

Because those decisions predated the policy, the requirements for a deprecation SEP were not applied to them retroactively. This grandfathering is narrow. It covers only features that the specification already described as deprecated on the date SEP-2596 reached Final. Every later deprecation follows the full procedure, and removing the two grandfathered features still follows the normal removal rules without exception.